At a materials-testing company, an engineer opens the copy of Claude Science that the IT team placed on his Windows PC. A message says the app was not installed because the file could not be confirmed, yet the program seems to be working, and he isn't sure what state it is in.

In the Claude Science desktop app on Windows, this message means that the copy he opened still runs but isn't installed. He can't fix that by fetching another copy, since the app is no longer offered for download. Because his IT team distributes the app, the step to take is to ask them why the PC couldn't confirm the file. The desktop app itself has closed, with access ending December 16, 2026 (January 8, 2027 for Enterprise), and Claude Science is now in Claude.